**Permissions for Entra ID sign-in to Microsoft Foundry**

An identity that Claude Code uses through Microsoft Entra ID, for example after `az login`, needs a role assignment on the Foundry resource. The same holds when an Entra-issued bearer token is passed in `ANTHROPIC_FOUNDRY_AUTH_TOKEN`. Custom roles are possible if the standard ones don't fit, but the two to consider first are `Cognitive Services User` and `Foundry User`; one of them is enough. A role listed as `Azure AI User` is the second of these under its earlier name.